**Protocol tab badge and Connection Info (MCP Inspector)**

The **Protocol** tab's Messages header and **Connection Info** are the two places where the MCP Inspector reports the negotiated protocol era. Protocol era says whether the connection uses legacy MCP, from before the 2026-07-28 revision, or modern MCP, as of that revision. On the Messages header the era appears as a badge. The information is shown once the Inspector has connected to the server.